# Code review: a wrapper around a Claude Code skill run

The script under review starts a forked skill (a skill that runs in a subagent) through Claude Code's non-interactive mode and saves the `stream-json` events.

```bash
claude -p "/audit" --output-format stream-json --verbose --include-partial-messages > events.jsonl
tail -n 1 events.jsonl > final.json
jq -c 'select(.parent_tool_use_id == "forked-command-audit")' events.jsonl
```

**Comment 1: the last line is not reliably the result.** A task notification or similar message can follow a `result` message and start one more turn. Select on `type` so that every result is found. A successful one holds any final response text, the running cost total and session metadata.

**Comment 2: the exact match is fragile.** Because the skill was launched by passing `/audit` as the prompt, no tool call exists to supply an ID, and its messages carry a `parent_tool_use_id` that starts with `forked-command-`. The name after the prefix can differ from the typed one. These messages need Claude Code v2.1.287 or later, and they come as one ordered batch after the skill finishes.

**Comment 3: handle `null`.** Subagent and forked-skill messages are `assistant` and `user` messages that name their run in `parent_tool_use_id`, while main-conversation messages hold `null` there. A prefix test needs a fallback for that case.

```bash
jq -c 'select(.type == "result")' events.jsonl
jq -c 'select((.parent_tool_use_id // "") | startswith("forked-command-"))' events.jsonl
```

**Comment 4: if the file is later replaced by a pipe.** Keep the reader quick. When a consumer falls behind, Claude Code waits at most 30 seconds for queued output to drain and then exits.